**What does "append-only" mean for a Claude Haiku 5.5 conversation, and why should I care? I'm just starting with the Messages API.**

It means that each new request adds messages at the end and leaves everything already sent exactly as it was. The reason is thinking blocks, the content blocks holding the model's reasoning, which your code sends back in later requests. A Claude Haiku 5.5 thinking block stays valid only while everything sent before it is unchanged. That covers three things: the `system` prompt, the `tools`, and every earlier message. Correcting a typo in the first user message counts as a change, and so does adding a tool definition halfway through the chat. This applies even if you never set `thinking`, because adaptive thinking is on unless you send `thinking: {"type": "disabled"}`.